**Checking a feature before building on it**

Before relying on a particular Claude feature in a Google Cloud project, confirm support for the specific offering you use, because the Anthropic managed and Google managed versions of Claude Models on Google Cloud document feature support separately. The list of offerings that support the feature is on that feature's page, reachable from the Features overview, under the heading **Availability**.